During tax season, an accounting assistant on the Claude API sends a long cached system prompt with every request and uses fast mode, the paid `speed` setting for faster output. The developer adds a simple handler: on a 429 rate-limit error, resend the request at standard speed. The assumption is that the retry will only write a little more slowly.

That assumption needs checking. The Fast Mode documentation states how fast mode is rate-limited and whether fast and standard speed share cached prefixes, the stored opening portions of prompts that prompt caching reuses. If they don't share them, the fallback request also meets a cold cache, and its long prompt is read as uncached input, which adds to the time to first token. The developer should look up both points and plan for 429s on that basis, since the retry may carry two slowdowns and not one.